An existing service might already answer incoming POST requests with 202 after placing them on a queue. Pointing Claude Managed Agents webhooks at such a route calls for no change to the success code. Anthropic treats the delivery as acknowledged when the endpoint's reply falls in the 2xx range, whichever code within that range it is. In Python with Flask, a route could end like this, where `enqueue` is the application's own function and `event` has been verified by `client.beta.webhooks.unwrap()` from the Anthropic SDK:

```python
enqueue(event)
return "", 202
```